"How many months until the money runs out if we add people?" A first-time founder has to answer this for an angel investor and is unsure of the arithmetic.

The sample hiring report `hiring_decision.md` in anthropics/claude-cookbooks works it through with made-up numbers for the fictional TechStart Inc. Gross burn is total monthly spending. Net burn is monthly gross burn minus monthly revenue: $525,000 − $290,000 = $235,000. Runway is cash in bank divided by monthly net burn, so $10,000,000 ÷ $235,000 gives 42.6 months.

Post-hiring runway takes an extra step, because one-time hiring costs leave the bank as well. The report first subtracts $129,000 from cash, leaving $9,871,000. It then divides by the new net burn of $300,000, which is $590,000 of gross burn minus $290,000 of revenue. The result is 32.9 months, a reduction of 9.7 months.